Sign-ups reported for an online language school fell sharply after a site update, yet the sales team says inquiries look normal. Lena, the school's marketer, suspects the measurement broke rather than the demand.

The `conversion-tracking-validator` skill in the HireOtto Marketing Skills plugin targets this kind of doubt. It validates the health of conversion measurement, compares activity and investigates regressions, meaning cases where tracking that worked before has degraded. It does so across whichever relevant connections are available among GA4, Google Ads and GTM (Google Tag Manager).

Lena has only GA4 and Tag Manager connected, and that is enough: the skill works with any one of those servers or any combination of them. She can run the validation with those two connected.